**Reference: drawing the document panel in the document-critique template**

The playground plugin in Anthropic's claude-plugins-official repository has a document-critique template for reviewing text in a single HTML file. Its left panel displays the whole document with line numbers, and clicking a suggestion card scrolls it to the relevant line. Three pieces of logic produce the panel.

**Formatting.** Markdown-style syntax is handled one line at a time. A line that begins with three backticks is skipped; it flips the `inCodeBlock` flag and opens or closes a `code-block-wrapper` div. A line that begins with "# " becomes an `h1`, and one that begins with "## " becomes an `h2`. Outside code blocks, two regex replacements convert backtick spans to `code` elements and double-asterisk text to `strong` elements.

**Matching.** Each suggestion has a `lineRef` string. The regex `/Line[s]?\s*(\d+)/` extracts its first line number, and the test `Math.abs(targetLine - lineNum) <= 2` accepts nearby lines. For "Lines 17-24" the captured number is 17, so lines 15 through 19 match.

**Highlighting.** A line with a suggestion gets a colored left border that shows status: amber means pending, green means approved, and red with reduced opacity means rejected.

```css
.doc-line.has-suggestion {
  border-left: 3px solid #bf8700;  /* amber for pending */
  background: rgba(191, 135, 0, 0.08);
}

.doc-line.approved {
  border-left-color: #1a7f37;  /* green */
  background: rgba(26, 127, 55, 0.08);
}

.doc-line.rejected {
  border-left-color: #cf222e;  /* red */
  background: rgba(207, 34, 46, 0.08);
  opacity: 0.6;
}
```

Only the first rule sets the border's width and style. The other two change its color, every rule adds a background tint at 0.08 alpha, and the rejected rule alone sets an opacity of 0.6.